The discover-brand skill belongs to Brand Voice, a plugin for Claude Cowork made by Tribe AI, which built it as a Cowork launch partner. Its files live in the `partner-built/brand-voice` folder of the anthropics/knowledge-work-plugins repository on GitHub. Users run the plugin's brand discovery feature with a slash command:

```
/brand-voice:discover-brand
```